**Q: We're about to move our Claude apps gateway server to Claude Code v2.1.300. Our policies still carry the self-hosted session host keys for Claude Desktop. Those carry over fine, right?**

No, they will stop the gateway from starting. From Claude Code v2.1.300, the Claude apps gateway fails at boot if a managed policy's `desktop` block, the part of `gateway.yaml` that sets Claude Desktop settings directly, contains any key whose name starts with `selfHosted`. The keys for a self-hosted session host fall under that rule.

Search every policy's `desktop` block for the `selfHosted` prefix and delete those keys before you upgrade the gateway to v2.1.300 or any later version.